Outcomes are a Claude Managed Agents feature that Amazon Bedrock does not support, yet the Bedrock session object (`BetaManagedAgentsBedrockSession`, beta) still has a list for their evaluation state. Expect that list to come back with no entries. The one exception is a session that already holds an outcome evaluation. The list is the `outcome_evaluations` field.